Marta runs operations for a 40-person software agency on a Claude Team plan. Developers have started sending her links to interactive pages that Claude Code published from their sessions, such as dashboards and annotated pull request walkthroughs. She wants to know who decides the rules for these pages and where.

These pages are artifacts: live, interactive web pages that Claude Code publishes from a session to a private URL on claude.ai. On Team and Enterprise plans, artifacts are on by default, and the organization's Owners control them from the claude.ai admin settings at `claude.ai/admin-settings/artifacts`. If Marta holds the Owner role, she opens that address and manages artifacts for everyone there; otherwise she asks an Owner. Pro, Max, and Ultra plans work differently: no admin management applies, and each artifact is private to its author until the author shares it.